The response header `anthropic-workspace-id` tells you where a Claude API request ran. It holds an ID starting with `wrkspc_`, identifying the workspace to which the request's API key or access token resolved, and it is sent for the default workspace as well. Two situations leave it out: a credential that resolves to no workspace, as with Admin API requests, and a request that fails before authentication finishes, such as one rejected with a 401 error.